**Continuing past a plan limit without changing plans**

A Max subscriber who has exhausted the five-hour session limit, the general weekly limit, or the separate weekly Fable limit can carry on using Claude under the same plan. So can a Pro subscriber stopped by the five-hour session limit or weekly limit, and an Ultra subscriber stopped by the general weekly limit or the separate weekly limit for Fable. In each case the thing to turn on is usage credits.